A developer maintaining a construction company's site-report plugin treats every scan error as a blocked build. One version reads `status` `errored` with `reason` `scan_unavailable`, and his status board marks it as hidden from members.

The board is claiming more than the data shows. With content scanning on (an organization setting in claude.ai), the Claude Enterprise Plugins API treats this `content_scan` state separately: the response does not show whether the scan withholds the plugin from members. Other `errored` reasons do withhold it.

A request to make that version the served one, `POST /v1/organizations/plugins/{plugin_id}`, checks the scan again, and the result determines the response. It returns `503` if the result is still unavailable, or `400 scan_failed` if the scan could not run. His script should handle both codes, and the board should show the state as undetermined.